**Does a tag total cover both halves of an upgraded project?**

It does if the upgrade copied the classic project's tags, and only for as long as no tag changes on either the `claude_proj_` ID or the `chan_` ID. Without copied tags, whatever the `chan_` ID used before someone set a tag on it carries no tag value. An empty filter entry, `tags[claude_project][cost_code][]=`, selects usage with no value for that tag; a filter's key is part of the URL and can appear in request logs. This is the effect of a project upgrade on Claude Platform's Usage and Cost Analytics API reports by project tag (beta header `analytics-usage-cost-2026-08-24`).